The `org_user_invite_` events in Claude Enterprise audit logs follow an invite to join the organization. `org_user_invite_sent` marks the initial invite. `org_user_invite_accepted` and `org_user_invite_rejected` carry `invited_role`, the role the invite is for. `org_user_invite_deleted` carries `invited_role` and `invited_email_address`. `org_user_invite_re_sent` carries those two values plus `invite_uuid`, the UUID of the created invite. A related event, `org_user_deleted`, records a user being deleted from the organization.